Before Claude Cowork can compare screens with a design system using local files, those files need to be in one place that Claude can reach. Drag the production screenshots, PR diffs, tokens file and component inventory into one folder on the computer, then grant Claude access through the Claude desktop app. This location is the working folder. It serves as both input and output, since the finished drift report is saved there too.